**Controlling hook overlap and stopped starts on self-hosted runners**

To stop a session's start immediately, with no attempt on other runners, a checkout hook on a Claude Code self-hosted runner exits with status 108. To keep `spawn-runner` hooks from overlapping, lower the per-orchestrator limit from its default of 4 down to 1. Overlap became possible on November 20, 2026, when version 2.1.330 let a new `spawn-runner` hook begin before earlier ones finish; the status 108 rule came in that version too. The flag that sets the limit is `--hook-concurrency`.